`agent_toolset_20260401` ends in `_20260401` because the prebuilt toolset of Claude Managed Agents is a versioned, static resource. When the underlying tools change, a new toolset version is created. A developer who names this version in an agent's tools therefore always knows exactly what the agent is getting.